No amount of waiting makes it time to resume deleting idle sessions' `/workspace` files while a rolled-back self-hosted Claude Managed Agents deployment remains on release 0.17.x or earlier. Whether you stay there for a day or a month, the condition that ends the pause is your next upgrade. The feature being held off is idle cleanup, which on those releases can delete files that are still needed.